A knowledge manager wants to see how much use the skills shared across the whole company get in claude.ai, apart from the ones people keep to themselves. So far he has sorted them by hand from a list he maintains.

The Claude API's beta Get Skill Usage endpoint reports this in `share_status`, which is one of `private`, `organization` or `public`. His organization needs a Claude Enterprise plan and an API key with the `read:analytics` scope. The field can be filtered with `filter[]=share_status:{value}`:

```
GET /v1/organizations/analytics/skills?date=2026-06-02&filter[]=share_status:organization
```

Share status applies to claude.ai only. It is null for skills used only in Claude Code or Office, which have no per-skill share-status concept, and it is null when share-status reporting is not yet available for the organization. A null value therefore should not be read as `private`.